**Coming from job queues, I think of a Claude Managed Agents session as a job that runs once submitted. A colleague says that's off. How so?**

Your colleague has a point. A session in Claude Managed Agents (beta) is an agent instance within an environment, and it acts as a state machine that tracks progress. What drives the actual execution is events. A session created with no events is registered but does no work. Send it a user event such as `user.message`, or include one at creation through `initial_events`, and the work begins.

The session also maintains conversation history across multiple interactions, so it isn't a single submission. Think of the session as the record of where things stand, and of events as what moves it forward.